**Keeping Claude Code's auto memory somewhere else**

To hold Claude's cross-session notes outside the default location, give Claude Code a path that is absolute or starts with `~/`. You can put it in user, project, local, policy, or `--settings` scope. Two conditions apply to project files. A value in `.claude/settings.json` or `.claude/settings.local.json` is honored under the workspace trust rule that governs hooks in settings files. And with `permissions.blockReadsOutsideWorkingDirectories` on, a directory chosen by a repository-supplied settings file isn't loaded, no matter where it is. The setting is `autoMemoryDirectory`:

```json
{
  "autoMemoryDirectory": "~/my-custom-memory-dir"
}
```